**The `form-action` directive in Claude connector sign-up**

`form-action` is a Content Security Policy directive that can block a redirect during sign-up from your connector, a Sign in with Claude beta feature. The symptom is a browser that stays on your page after a form post. If your policy has this directive, add two entries to it: `https://auth.claude.com` and the origin of Claude's `redirect_uri`.